One round of a hand-written browser agent, using the beta browser toolset in the Claude TypeScript or Python SDK without the tool runner, has four steps. Send the request with `client.beta.messages.create`. Record `response.content` in the history under the assistant role. Exit when Claude made no toolset calls. Otherwise handle the calls in order, running them until one fails and skipping the rest, and send every result back in one user message. To bound the repetition, Anthropic's example uses a constant set to 10, `MAX_TURNS`.

```typescript
const MAX_TURNS = 10;
for (let turn = 0; turn < MAX_TURNS; turn++) {
  // request, record, exit or answer the calls
}
```